**Q: One of our MCP tools echoes its access token back in debug output. With self-hosted Claude Managed Agents, how far can that token travel?**

Quite far. When an MCP server writes an access token into an answer, such as a tool result, the self-hosted Claude Managed Agents server doesn't always remove it. A token that stays in the answer becomes part of the session history. From there it reaches your inference provider (the service that answers the server's model calls), the workers that run the agent's shell and file tools, your database, the backups of that database, and anyone who can read the session. Since removal isn't guaranteed, stop the MCP tool from putting the token in its output.